# Questions and answers: when the Messages API silently drops Claude Haiku 5.5 thinking blocks

A thinking block is a content block of type `thinking` that carries a model's reasoning from one request to the next when your code sends it back.

**Can any account send back a Claude Haiku 5.5 thinking block?**
No. The block is usable by the account that generated it and by accounts linked to that one. If some other account includes it in a request, the API removes it before Claude Haiku 5.5 sees the input.

**Does that request fail?**
It succeeds. The model answers without the reasoning that the removed block held, and no error signals the loss.

**Whose code runs into this?**
Code that saves conversations and later replays them through a different account. One example is a service that keeps several customers' conversations in one store. Such a service should send each conversation through the account that created it.

**Is there another case where blocks disappear without an error?**
Yes, a move from Claude Haiku 5.5 back to Claude Haiku 4.5. Claude Haiku 4.5 is unable to read thinking blocks written by Claude Haiku 5.5, so the API strips them from the request and returns no error.

**What about the opposite move?**
A conversation that begins on Claude Haiku 4.5 and continues on Claude Haiku 5.5 retains its reasoning.

**Should a fallback trim the conversation before handing it to the other model?**
No. A router or fallback that moves a conversation from one model to another should go on sending the complete history.